After a night of 400 errors, the on-call engineer for a freight-quoting agent on Claude Fable 5.1 wants a setting that makes them disappear. The cause is known: the agent rewrites its system prompt with live fuel prices on every request.

Such a setting exists. Under preserved thinking, the Claude API checks each replayed `thinking` block against the `system` prompt, `tools` and earlier messages, and an enforced mismatch returns a 400 by default. A developer can opt in to `drop_block`, which has the API drop the mismatched block instead.

It is not a fix. A visible failure becomes a silent loss: requests succeed, while Claude Fable 5.1 continues without the reasoning that followed the edit. The repair is to keep the system prompt unchanged for the conversation and append changing state, such as prices, as new turns.